Reading cached tokens on Claude Haiku 5.5 costs $0.01 per million when the prompt is 100,000 tokens or shorter and $0.05 per million when it is longer. Storing them first costs more and depends on duration: the 5-minute write is $0.125 per million for shorter prompts and $0.625 for longer ones, and the 1-hour write is $0.20 and $1. These are the model's prompt caching rates, and read prices differ on other Claude models.